# Who should handle Claude Tag on-call? A guide by plan and role

Claude Tag on-call places Claude in Slack incident response and exists on the Team and Enterprise plans. Each organization has exactly one on-call, found at `claude.ai/oncall` or through **On-call** in the sidebar of **Code** in claude.ai. All who can reach that page view the same settings.

## Running setup

**On the Team plan,** any member can open the page and go through setup. Opening it doesn't guarantee that every edit sticks: an organization-wide change saves only if the person's account is permitted to make that change.

**On the Enterprise plan,** two kinds of people qualify. One is an Owner. The other is a Claude Tag admin, a member whose custom role has **Claude Tag Admin** set to **Can manage**. The built-in **Admin** role isn't enough, and neither is being a channel manager. Those members, like everyone else, have no **On-call** entry in the **Code** sidebar and can't open setup.

## Making changes afterward

Later changes to the on-call are made at `claude.ai/oncall`. Outside setup, the on-call's Access bundle (its connections, repositories, and skills) is managed by these roles:

| Task | Who to ask |
|---|---|
| Edit the bundle in Give Claude access | Owner, or a Claude Tag admin on Enterprise |
| Set per-channel access | Owner, or a Claude Tag admin on Enterprise |
| Change the monthly spend limit | Owner |

The spend limit matters because on-call work is billed to the organization as usage, and the monthly limit is how that bill is capped.